**Q: Is the 25000 response cap in the mcp-builder Node guide measured in tokens?**

It is measured in characters. The Node/TypeScript guide in the mcp-builder skill of the anthropics/skills repository says to add a constant named `CHARACTER_LIMIT`, which sets the maximum size of a tool's response, in order to prevent overwhelming responses. The constant is exported at module level from `constants.ts`:

```typescript
// At module level in constants.ts
export const CHARACTER_LIMIT = 25000;  // Maximum response size in characters
```

A tool compares its result against the cap with `result.length > CHARACTER_LIMIT`. This guide covers v1 of `@modelcontextprotocol/sdk` and applies only to projects that already depend on v1.